Printing every limiter that applies to a Claude organization's Messages API traffic and its supporting resources needs no manual paging in Python. One loop walks the rate limit groups, and the SDK requests more pages as the loop advances. An inner loop reads the limiter name and the configured number from each item in `entry.limits`. The method behind this is `client.organization.rate_limits.list()` from the Rate Limits API, which requires Admin API credentials; keys scoped to a single workspace don't work.

```python
import anthropic

client = anthropic.Anthropic()

for entry in client.organization.rate_limits.list():
    print(entry.group.type, entry.models)
    for limit in entry.limits:
        print(limit.type, limit.value)
```